`.previousMessageId(previous.id())` links a Claude API request to the response before it when cache diagnostics is in use. In the Anthropic Java SDK it is set on the `DiagnosticsParam` builder for each turn after the first, with `previous` holding the earlier response.

```java
.diagnostics(DiagnosticsParam.builder().previousMessageId(previous.id()).build())
```

The block that is to be cached is marked with `CacheControlEphemeral`. The feature is non-beta and runs on `client.messages()`.